The Connectors tab of the Claude Enterprise role editor offers three permission levels for a custom role: "Always allow," "Always ask," and "Blocked." A level can be applied to all connectors, to each connector, or to each tool on a connector, where a connector is a connected app or service like Slack. A connector can also be set to Custom, which lets you set each of its tools individually.